**Where to look first when a federated pod gets a bare 401**

Printing the full error body does not help when Anthropic refuses a Kubernetes service account token during a Workload Identity Federation exchange. The `401` response says `Authentication failed` and is opaque, so the pod cannot learn the deny reason from it. That reason is kept in the Claude Console instead. Open `https://platform.claude.com/keys/workload-identity?tab=history`, which selects the history tab under Workload identity, and read it there. This view is the authentication history page.